Options table is the name for the lever-by-lever list in the report of a measured latency search, where many changes to a Claude API workload are weighed on an eval. It fills the report's "what was tried" part. A lever is a candidate change for reducing latency, and each one that was looked at gets one row. That includes levers that never ran: their rows show the status "not tried" together with a reason.